A maintenance planner logs a press breakdown and wants to know what happened, not to wade through screens of structured data meant for another program.

Claude for Manufacturing's shared reply rules separate that data out as a "record": a handoff to another skill or a store. Records include a contract payload (a downtime record, a geometry estimate), a register row, a pulse day record, a supplier bid record, a selection record and a sourcing-event row. A record is never pasted into the reply as a raw YAML or JSON block. The stated reason is that a quality manager, a buyer or an estimator should not have to read 150 lines of field names to find out what happened.

The raw form stays available on request. If the planner says "show me the YAML", the skill is told to print it.